**All my logs say is that a Claude request from Ruby timed out. Where's the underlying reason hiding?**

Read `cause`. In the Anthropic Ruby SDK, `Anthropic::Errors::APIConnectionError` and its subclass `APITimeoutError` keep the underlying exception there:

```ruby
begin
  anthropic.messages.create(
    max_tokens: 1024,
    messages: [{role: "user", content: "Hello, Claude"}],
    model: :"claude-opus-5-6"
  )
rescue Anthropic::Errors::APIConnectionError => e
  puts e.cause
end
```

Because the timeout class inherits from the connection class, that one `rescue` covers both. More broadly, the SDK raises a subclass of `Anthropic::Errors::APIError` in two situations: when it can't connect to the Claude API, and when the API returns an error response with a 4xx or 5xx status.